For a weekly operations report, Kwame filters his organization's Claude API telemetry destinations by workspace and titles the resulting count "active exports". A teammate points out that one row in the list isn't enabled.

The filter never promised active destinations. On List Telemetry Destinations, the beta organization endpoint `GET /v1/organizations/telemetry_destinations`, the `workspace_ids[]` query parameter asks only whether a destination covers at least one of the given workspaces. Destinations in either state can match.

To count only the enabled ones, Kwame reads the `state` object on each item in `data` after the response arrives. An enabled destination shows this in the example response:

```json
"state": {
  "type": "enabled"
}
```

His report keeps the rows with that value and drops the rest.